People engage with AI in more than one way, and a Claude Academy course teaches learners to distinguish three of them. By the end of "AI Fluency: Framework and foundations," which is about collaborating with AI effectively, efficiently, ethically, and safely, a learner should be able to tell those modes of engagement from one another. Their names are Automation, Augmentation, and Agency.